A field-inspection app for farm equipment runs on laptops with patchy connections. Its Rust developer plans to wrap every Claude call in a loop that tries again after a dropped connection or a server hiccup.

The Anthropic Rust SDK, in beta, already retries certain errors by default. It retries up to two times, which makes three attempts in all. The errors covered are:

- connection errors
- timeouts
- 408 Request Timeout
- 409 Conflict
- 429 Too Many Requests
- 5xx server errors

An ordinary call gets this behavior with no extra code:

```rust
let client = Client::from_env()?;
let message = client.messages().create(params).await?;
```

If the connection fails on the first attempt, the SDK tries again on its own. The count can be changed with `max_retries()`. Some create methods, such as `client.messages().batches().create()`, are retried in fewer cases.